**Sending a Zoom GraphQL query from Python**

To run a GraphQL query against Zoom from code, a client POSTs `query` and `variables` as JSON, reads the JSON reply, raises the first error's message if the reply has `errors`, and returns `data` if it does not:

```python
import requests

def graphql_query(query, variables=None):
    response = requests.post(
        'https://api.zoom.us/graphql',
        headers={
            'Authorization': f'Bearer {access_token}',
            'Content-Type': 'application/json'
        },
        json={
            'query': query,
            'variables': variables or {}
        }
    )
    
    result = response.json()
    
    if 'errors' in result:
        raise Exception(result['errors'][0]['message'])
    
    return result['data']
```

This helper, and a matching JavaScript one built on `fetch`, appear in the partner-built Zoom plugin's reference for the beta Zoom GraphQL API in Anthropic's knowledge-work-plugins repository.